A site reliability engineer keeps all configuration for his Linux hosts in one shared folder and links to it from wherever each tool expects its files. He did the same for `/etc/claude-code/managed-settings.json`, and now `claude doctor` shows a warning that names the file. He fears the policy is off.

It is still on. Claude Code's file-based managed policy files, meaning `managed-settings.json`, the files in `managed-settings.d/`, and `managed-mcp.json`, can be deployed as symbolic links, and Claude Code reads whatever file a link leads to. When the link leads outside the system directory, or Claude Code can't confirm that it stays inside, the policy applies anyway, and a warning naming the file shows up in `/status` and `claude doctor`. To clear it, he points the link at a target inside the system directory, which is `/etc/claude-code/` on Linux and WSL.